A site manager for a construction company cannot find his company card, and he also expects to need a higher spending ceiling next month. Both matters fall under the Cards feature of the Pliant connector for Claude. Pliant is a corporate card and spend management platform, and the connector lets users request cards, change limits, lock or unlock cards, and approve requests from within Claude. He can lock the missing card and unlock it if it turns up, as far as his Pliant permissions allow. The higher ceiling comes with a condition: the Pliant listing states that card requests and limit changes follow the organization's approval rules. Asking through Claude therefore leaves his company's approval process in place, whether he wants a new limit or a new card.